A fishing charter's booking bot checks conditions before confirming trips. Its developer planned for two round trips: one where Claude finds the forecast tool and another where Claude calls it.

With the Claude API's tool search tool (Claude 4.5 and later models, such as `claude-opus-5-6`), one assistant response can contain the search call, its results, text and the call to the discovered tool:

```json
{
  "role": "assistant",
  "content": [
    { "type": "text", "text": "I'll search for tools to help with the weather information." },
    { "type": "server_tool_use", "id": "srvtoolu_01ABC123", "name": "tool_search_tool_regex",
      "input": { "pattern": "weather", "limit": 10 } },
    { "type": "tool_search_tool_result", "tool_use_id": "srvtoolu_01ABC123",
      "content": { "type": "tool_search_tool_search_result",
        "tool_references": [{ "type": "tool_reference", "tool_name": "get_weather" }] } },
    { "type": "text", "text": "I found a weather tool. Let me get the weather for San Francisco." },
    { "type": "tool_use", "id": "toolu_01XYZ789", "name": "get_weather",
      "input": { "location": "San Francisco", "unit": "fahrenheit" } }
  ],
  "stop_reason": "tool_use"
}
```

The `stop_reason` is `"tool_use"`. The bot runs `get_weather` and returns a `tool_result` for `toolu_01XYZ789`, exactly as in standard tool use. The `srvtoolu_01ABC123` search already ran on Anthropic's servers and must never receive a `tool_result`.